**REQUIRED vs ADVISABLE in claude-for-legal's policy-monitor: what's the difference?**

These are the two classes into which the policy-monitor skill, part of Anthropic's ai-governance-legal plugin, sorts the gaps it finds between an AI policy and actual practice. In the skill's short definitions, a gap is REQUIRED when the policy misrepresents current practice, and ADVISABLE when the policy is silent. The skill's fuller test for REQUIRED covers a commitment that an output contradicts, and also an approved use case that has no policy coverage and affects external parties. Its example is a policy saying "we do not use AI in employment decisions" after an AI impact assessment approved an AI-assisted hiring screening tool with human review required.